# How to prepare an organization for Claude Code 2.1.326

Claude Code 2.1.326 shipped on November 16, 2026, with several changes that an administrator should review before an organization moves to it from an earlier version.

1. **Audit the plugins you deploy.** The release stopped refusing enabled plugins over a malformed display field in `plugin.json`. Those plugins began to load, together with their hooks and MCP servers. Look for plugins that were enabled but never ran, and decide whether you want them running.

2. **Confirm that your proxy accepts CONNECT.** Remote Control, which connects a Claude Code session to a phone or browser, was changed to send its requests through a proxy over a CONNECT tunnel. Where a proxy refuses CONNECT, Remote Control stops with an error.

3. **Review git filters and helpers.** Three operations started running git with a stricter `PATH`: creating a worktree, `/teleport`, and IDE checkouts. A git filter or helper that is configured by its bare program name may need its full path.

4. **Tell whoever reads your usage dashboards.** Cowork cloud sessions were changed to hold the organization's OpenTelemetry export until the first turn. A session that never receives a message exports nothing. The `claude_code.session.count` metric can fall as a result, so a lower number after the update does not by itself show that people did less work.

To see whether a given machine already has these changes, run:

```bash
claude --version
```